**What knobs do I have for locking down Claude Code sessions messaging each other?**

Claude Code gives you three controls over cross-session messaging, the feature in which Claude uses its `SendMessage` tool to pass text from one of your sessions to another.

1. Set `isolatePeerMachines` to `true` so that you must approve a message before it reaches a cloud session or a Remote Control session on another machine.
2. Set `crossSessionInbound` to `refuse` so that a session turns away the messages your other sessions send it.
3. Add permission deny rules naming `SendMessage` and `ListAgents` to remove those tools from a session. Denying `SendMessage` also removes messaging to subagents and agent-team teammates.

You can use the refuse setting and the deny rules separately or together.